**Does network access during grading matter for the Claude Fable 5.2 SWE-bench Pro comparisons?**

Yes, in two ways. First, it shrank the problem set. Claude Fable 5.2 ran on a version of the coding benchmark whose grading containers, the environments that test a solution, have no network access. The reference solution fails without the network on 15 of the 478 problems used for Anthropic's Claude Opus 5.5 comparisons, so comparisons with Claude Fable 5.2 count the remaining 463.

Second, it left the grading uneven. The Claude Fable 5.1 and Claude Opus 5.5 figures shown next to Claude Fable 5.2 are counted over those same 463 problems, but they were graded with network access. The problem set is matched across the models, and the grading setup is not.